**Auto-connect (Enterprise Managed Auth)**

Auto-connect lets an organization connect its users to a Claude connector without the interactive OAuth consent step. In place of that step, the connection relies on an identity assertion, which is signed either by the organization's identity provider or by Claude. The developer of the remote MCP server supports auto-connect through Enterprise Managed Auth, which has the authorization server accept those assertions.